Users of a gardening-advice site stare at a spinner while Claude checks frost dates, reads the result and writes its answer. The developer wants words on screen as they are produced, through every round of lookups.

In the TypeScript SDK, the beta tool runner does this when it is created with `stream: true`. It is read with two nested loops. The outer loop yields one stream per runner iteration, meaning one message. The inner loop yields that iteration's events.

```typescript
const runner = client.beta.messages.toolRunner({
  model: "claude-opus-5-6",
  max_tokens: 64000,
  tools: [getFrostDates], // defined with betaZodTool
  messages: [{ role: "user", content: "When can I plant tomatoes in Leeds?" }],
  stream: true,
});

for await (const messageStream of runner) {
  for await (const event of messageStream) {
    if (event.type === "content_block_delta" && event.delta.type === "text_delta") {
      process.stdout.write(event.delta.text);
    }
  }
}
```

The items from the outer loop are streams, so text is read only inside the inner loop.